**When to connect audio in a Zoom Video SDK Windows app**

Audio is not connected at the moment of joining in the Zoom Video SDK Windows samples; it is connected afterwards, from a callback. The samples reference in the Zoom plugin for Claude splits this into two steps. First, the join config turns the audio connection off. Second, the app overrides the session-join callback and starts audio there through the audio helper.

```cpp
context.audioOption.connect = false;  // Join config

void onSessionJoin() override {
    sdk->getAudioHelper()->startAudio();  // Connect here
}
```

The callback involved is `onSessionJoin()`, and the method it calls is `startAudio()`.